**I've uploaded Skills through `/v1/skills` before. Is that step needed for Claude Code as well, and where do the files go?**

Skip the upload. In Claude Code, custom Agent Skills are filesystem-based: each one is a directory with a `SKILL.md` instruction file inside, and Claude discovers it and uses it automatically. The `/v1/skills` endpoints are for Skills used on the Claude API.

Two locations are recognized. Personal Skills belong in `~/.claude/skills/`, and project Skills belong in `.claude/skills/`. A Skill named `pdf-processing` would be laid out in one of these ways:

```
~/.claude/skills/pdf-processing/SKILL.md   # personal
.claude/skills/pdf-processing/SKILL.md     # project
```

Choose the first path for a Skill that is your own, and the second for one tied to a particular project.